Diego maintains the back end of a travel site. His conversion function is wrapped and ready, and he needs to know where it plugs in when a traveler's question goes to Claude.

In the TypeScript Claude Agent SDK, it goes in the `options` of `query`. His `converterServer` is an in-process MCP server returned by `createSdkMcpServer`, containing the custom tool `convert_units`. `mcpServers` registers the server under the key `converter`, and `allowedTools` pre-approves the tool. Messages arrive one at a time through `for await`:

```typescript
import { query } from "@anthropic-ai/claude-agent-sdk";

const prompt = "Convert 100 kilometers to miles.";

for await (const message of query({
  prompt,
  options: {
    mcpServers: { converter: converterServer },
    allowedTools: ["mcp__converter__convert_units"]
  }
})) {
  console.log(message);
}
```

Both option names are camelCase in TypeScript. Because a single-shot `query()` throws after yielding an error result, Diego wraps the loop in `try`/`catch`.